A penetration tester hired by a media company asks what happens if the agent's shell goes looking for the secret its worker uses. Could it touch someone else's session?

The openshell-policy design in anthropics/claude-quickstarts acknowledges that the agent can read its own Claude Managed Agents session token, because its shell runs as the worker's user. The shell is a child of the worker, so inside the NVIDIA OpenShell sandbox it can also use the routes of the base rule, from the platform's `policy/base.yaml`.

There are six such routes. Four are pinned to the agent's own session, which keeps it from reaching any other through them. The two work item routes are pinned only to the environment:

```
work/*/heartbeat
work/*/stop
```

On those two routes, the limit is the API's check of the session token, not the policy.